`mcp_servers` and `mcp_toolset` work as a pair when `client.beta.agents.create` connects an MCP (Model Context Protocol) server to an agent in Claude Managed Agents (beta). The first gives the server a `type`, a `name` and a `url`. The second sits in `tools` and repeats that name in `mcp_server_name`. Leave auth out of the server entry, since it goes in a vault. The TypeScript SDK form:

```typescript
const agent = await client.beta.agents.create({
  name: "MCP Agent",
  model: "claude-opus-5-6",
  mcp_servers: [
    { type: "url", name: "my-tools", url: "https://my-mcp-server.example.com/sse" },
  ],
  tools: [{ type: "mcp_toolset", mcp_server_name: "my-tools" }],
});
```